A research lab's IT assistant maintains a machine that still has OpenSSL 1.1.1. Reading through the certificate commands for an Anthropic MCP tunnel, he wonders why they supply extensions from a separate file, and whether they will run on his version.

They will. The `/create-docker-mcp-tunnel` command in the mcp-tunnels plugin signs the server certificate with `-extfile` rather than `-copy_extensions`, because `-copy_extensions` exists only in OpenSSL 3.0+.

```bash
openssl x509 -req -in /tmp/server.csr \
  -CA data/ca.crt -CAkey data/ca.key -CAcreateserial \
  -out data/tls.crt -days 90 -extfile data/tls.ext
```

The choice does two things. It keeps the commands working on OpenSSL 1.1.x, and it adds the `AuthorityKeyIdentifier` extension that mcp-proxy, Anthropic's proxy in the tunnel stack, requires. The file `data/tls.ext` holds the line `authorityKeyIdentifier = keyid,issuer`.